**Q: I'm putting three hooks on the Write tool in my Claude Code plugin. I assumed they run top to bottom, so my second check could build on what the first one found. Will that work?**

It won't. The plugin-dev plugin's hook-development skill states that all hooks matching an event run in parallel. In this configuration, the two command hooks and the prompt hook all run in parallel:

```json
{
  "PreToolUse": [
    {
      "matcher": "Write",
      "hooks": [
        {"type": "command", "command": "check1.sh"},
        {"type": "command", "command": "check2.sh"},
        {"type": "prompt", "prompt": "Validate..."}
      ]
    }
  ]
}
```

Because of this, hooks don't see each other's output and their ordering is non-deterministic. `check2.sh` cannot count on `check1.sh` having finished. The skill's advice is to design each hook to be independent and never to rely on execution order.